**legacy Claude in Slack** is the marker that identifies a Slack workspace or channel still set to Legacy, the earlier per-user version of the app. It appears in the **Changes from defaults** column under **Claude's access > Channels** in the Claude Tag admin settings. To fix a marked row, an admin opens it, goes to its **Advanced** tab, and sets **Claude Tag version** to **New**. The **Slack** row is an exception that never shows the marker and has to be checked separately.